**After load testing I have a pile of throwaway memory stores. How do I get rid of them completely from the command line, history and all?**

Delete them. For Claude Managed Agents memory stores (beta), `DELETE /v1/memory_stores/{memory_store_id}` permanently removes the store together with every memory and every memory version inside it. The CLI command is `ant beta:memory-stores delete`, and the Python SDK method is `client.beta.memory_stores.delete()`.

Archiving won't do what you want here. An archived store is merely made read-only and blocked from being attached to new sessions. Since deletion takes the version history with it, check that the IDs you pass belong to test stores, and export any versions you care about through the API beforehand.